**Q: I hit interrupt on a Claude Managed Agents session before lunch, planning to resume later. When I came back, the workflow run had ended with `timeout_error`. How?**

An interrupt isn't a dependable pause button for runs. In Managed Agents (beta), after a `user.interrupt` the session's workflow runs might pause or might keep running, and their events might not show which happened. Even when a run does pause, its lifetime might keep passing. A run left alone long enough can therefore end with `timeout_error`, as yours did.

If you still want the work after interrupting, send a `user.message` asking the agent to continue its runs. If you don't, send one asking it to stop them.